# Zip, Separate Files or Directory Helper: Choosing How to Send a Custom Skill

Before picking an upload method for the Claude Skills API, you need a finished bundle. A bundle is a directory with a top-level `SKILL.md`, whose YAML frontmatter supplies `name` and `description`, plus whatever scripts or resources support it. Once uploaded, this custom Agent Skill becomes available in your workspace.

| Situation | Method |
|---|---|
| You want to send one archive | Upload a zip, built for example with `zip -r financial_skill.zip financial_skill/` |
| You assemble the file set yourself | Upload individual file objects |
| The Skill is a directory and you use the Python SDK | `files_from_dir()` |
| The Skill is a directory and you use the Rust SDK | `Upload::from_dir()` |
| The Skill is a directory and you use the CLI | `ant apply` |

The Python helper is imported and given the directory name:

```python
from anthropic.lib import files_from_dir

files = files_from_dir("financial_skill")
```

**File names matter.** An uploaded file is identified by the name you attach to it. With cURL, that name is the `;filename=` suffix. With the SDKs, it comes from the file name arguments.

**Two rules hold for every method.** First, `SKILL.md` has to be at the upload root or at the top of a single enclosing folder. The zip command above produces the second layout, with `financial_skill/SKILL.md` inside the archive. A `SKILL.md` nested two folders deep meets neither condition.

Second, the whole upload must be under 30 MB, and the limit counts uncompressed size. Zipping therefore doesn't help an oversized bundle: a 12 MB archive that expands to 40 MB is over the limit.